**What a removal leaves behind: reading deletions and revocations**

In the activity feed of the Claude Compliance API (`GET /v1/compliance/activities`), a record that something was removed often carries consequences or limits that its name does not show. Four cases illustrate this.

Removing a runner disturbs work in progress. `claude_code_runner_deleted` is written when a Claude Code self-hosted runner is forcibly taken out of its pool. Sessions assigned to that runner are returned to the pool's queue. The exception is a session that had already been requeued repeatedly, which is marked stuck and not queued again.

Revoking a credential leaves no copy of it. `claude_code_credential_revoked` applies to a Claude Code runner pool key, agent proxy key, runner token or session token, and the credential itself is never recorded.

Withdrawing an invitation takes access away. When a member withdraws an invitation to an artifact from someone outside the organization, `claude_artifact_invite_revoked` is recorded with that member as actor, and any access the invitation granted is removed. The earlier history lies in `claude_artifact_invite_created`, for inviting or re-inviting an outside email address, and `claude_artifact_invite_role_updated`, for changing the access level of a pending or accepted invitation. Each of those also names the acting member as actor.

Deleting an artifact may not count as moving it. `claude_artifact_moved` records moves into, out of or between folders, shared or not, by the owner or anyone else. When the artifact leaves its folder because it was deleted or because an account was erased, a move might not be recorded, so folder contents rebuilt from moves alone can be wrong.